A choir director wants recordings of her remote sectionals to show the singers side by side, not just whoever is making sound. The developer of her Windows recording app needs to change the layout that gets captured.

She is asking for gallery view in place of active speaker view. The partner-built Zoom plugin in Anthropic's knowledge-work-plugins repository explains the switch in its Zoom Meeting SDK local-recording guide. The app gets the `IMeetingUIController` from `GetUIController()` on the meeting service and calls `SwitchToVideoWall()` before starting the recording.

```cpp
void switchToGalleryView() {
    IMeetingUIController* uiController = g_meetingService->GetUIController();
    if (uiController) {
        SDKError err = uiController->SwitchToVideoWall();
        if (err != SDKERR_SUCCESS) {
            std::cerr << "Failed to switch to gallery view" << std::endl;
        }
    }
}
```

Order matters here, so `switchToGalleryView()` comes ahead of `StartRecording()`. Calling `SwitchToActiveSpeaker()` on the same controller switches to active speaker view.